Help with complex debugging, support on architectural decisions and instant feedback on code quality and performance optimization are the benefits an Anthropic case study lists for experienced developers, who gained a pair programmer that was always available. Those developers worked at Palo Alto Networks, and the pair programmer was Claude on Google Cloud, deployed there as Claude 3.5 Haiku and Claude 3.5 Sonnet.